**Q: What has to be true before `/ip-legal:takedown --counter` drafts a counter-notice?**

Four conditions, which the skill calls the predicate, are confirmed first. The content was taken down in response to a §512 notice. There is a good-faith belief of mistake or misidentification. The user is ready for the federal-jurisdiction admission. An attorney is in the loop. After confirming these, the takedown skill, which is part of the ip-legal plugin in Anthropic's anthropics/claude-for-legal repository, has Claude draft the §512(g)(3) counter-notice. A checkpoint called the loud gate follows, covering the federal-jurisdiction admission and the perjury statement. The output is written only after that gate has run.